**I inherited a pile of Cypress tests and don't really follow what they do. My understanding is that Claude's Cypress plugin has a skill just for walking through them. Correct?**

Correct, and the skill is called `cypress-explain`. Included in the Cypress plugin for Claude, it explains Cypress tests of both types, E2E (end-to-end) and component. It also answers more general questions about using Cypress and how Cypress behaves. The skill is intended for requests such as explaining how a specific test works or explaining how Cypress itself works, so asking Claude to take you through an inherited test fits it well. Changing tests is handled by a different skill in the same plugin, `cypress-author`, which creates, updates and fixes them.